# Action and outcome table for a session held at its budget

A Claude Managed Agents session (beta, header `managed-agents-2026-04-01`) that reaches its budget, a hard cap on spend at public list rates, goes idle with `stop_reason` set to `budget_reached`. From then on it takes only events that settle work already in progress.

| Client action | Accepted? | Outcome |
|---|---|---|
| `user.message` or another event that starts new work | No | 400 error naming the accepted events |
| `user.tool_result` or `user.custom_tool_result` | Yes | Recorded, no model request follows, session stays paused |
| `user.tool_confirmation` | Yes | Settles the pending confirmation without lifting the cap |
| `user.interrupt`, all threads paused at the cap | Yes | Stops no thread and is absent from the event list |
| Session update that changes or removes the budget | Yes, if valid | Work paused by the budget resumes |

A returned tool result closes out the call and nothing more. Code that expects the agent to respond to that result will wait until the budget is changed or removed.

The interrupt row carries a side effect. If the session has open workflow runs, the interrupt can pause them, just as an interrupt sent at any other moment can. Such runs ignore a later budget update.

After the update, the event stream separates the two kinds of run. Each run that the budget paused gets `workflow_run.status_running`. A run that an interrupt paused gets nothing from the update and needs two steps in order: the budget is changed or removed, and then a `user.message` asks the agent to continue its runs. Sending that message first fails, since the session is still at its cap.